Because the final equity research report cannot be publication-ready without every input, Anthropic's initiating-coverage skill does not allow gaps to be filled with placeholders, substitute sections or a partial assembly. When the research, model, valuation or chart work from Tasks 1-4 is unfinished, the directive to Claude is to halt at once and name the outstanding tasks for the user. This rule opens the workflow for Task 5, Report Assembly.